A browsing agent picked up injected instructions from a web page, and its developer deleted that text from the saved conversation. The Claude API now returns a 400 naming one of Claude's reasoning blocks.

Preserved thinking requires the conversation before a replayed `thinking` block to be unchanged, so the deletion invalidated it. Sending `prefix_mismatch_behavior: "drop_block"` would leave that thinking in the stored history, so manual removal fits here. It applies after removing a secret, personal data or injected text, where the setting cannot be sent, and where thinking is off.

Strip the block the error names, plus each `thinking` and `redacted_thinking` block after it, and keep them out of later requests. One condition widens the cut: if the history contains `role: "system"` messages, or two consecutive messages with the same role, strip all `thinking` and `redacted_thinking` blocks.